**What an onboarding or offboarding script cannot do to Claude Enterprise administrators**

A script that invites new hires to a Claude Enterprise organization through the Admin API has two roles to choose from, and neither is administrative. The same pair applies to role updates. If a new hire must become an owner or a membership admin, someone makes that assignment in claude.ai organization settings. Offboarding has a matching limit: members with administrative roles can be neither changed nor removed by API calls. The two assignable values are `user` and `managed`.